**Stream Session Thread Events (Amazon Bedrock)**

Stream Session Thread Events is a beta endpoint of the Claude API for Managed Agents on Amazon Bedrock. It uses the GET method and delivers the events of one thread within a session as server-sent events. The session and the thread are both named in the URL path:

```
GET /anthropic/v1/sessions/{session_id}/threads/{thread_id}/stream
```

The stream is scoped to the single thread identified by `thread_id`.